A second Claude model is only worth adding if the combination beats what one model can do alone. To establish that bar, take a sample of your real traffic and run it at two or three settings of the effort parameter (the control for how much the model thinks, calls tools, and checks itself). This procedure is an effort sweep. One warning applies: switching top-level effort mid-session invalidates the prompt cache, which skews the results, so each level needs a separate session.